Before any DoubleVerify (DV) MCP tool is called through the Beta DoubleVerify plugin for Claude, one particular skill must already be loaded, according to that skill's own instructions. They add that it should be loaded first whenever the session contains DV MCP tools. This skill, described as the required entry point for all access to DV Pinnacle data on that surface, is dv-reporting.